# Decision guide: delete, archive or redact in the Anthropic TypeScript SDK beta

The beta resources of the Anthropic TypeScript SDK, reached through `client.beta`, do not all offer the same removal methods. Start from the kind of object you hold.

**You hold a memory store ID.** A memory store, the container for individual memories, offers two choices. `client.beta.memoryStores.archive(memoryStoreID, { ...params })` is a POST to /v1/memory_stores/{memory_store_id}/archive, and its result is the `BetaManagedAgentsMemoryStore`. `client.beta.memoryStores.delete(memoryStoreID, { ...params })` is a DELETE on /v1/memory_stores/{memory_store_id}, and its result is a different type, `BetaManagedAgentsDeletedMemoryStore`.

**You hold the ID of one memory.** Call `client.beta.memoryStores.memories.delete(memoryID, { ...params })`. The first argument is the memory's ID and not the store's, even though both appear in DELETE /v1/memory_stores/{memory_store_id}/memories/{memory_id}. It returns a `BetaManagedAgentsDeletedMemory`, whereas `retrieve` and `update` on that path return a `BetaManagedAgentsMemory`.

**You hold a memory version ID.** The `memoryVersions` resource has just `retrieve`, `list` and `redact`, with no create, update or delete method. To redact a version, call `client.beta.memoryStores.memoryVersions.redact(memoryVersionID, { ...params })`. It sends POST /v1/memory_stores/{memory_store_id}/memory_versions/{memory_version_id}/redact and returns a `BetaManagedAgentsMemoryVersion`.

**You hold a file ID.** `client.beta.files.delete(fileID, { ...params })` sends DELETE /v1/files/{file_id} and returns a `BetaDeletedFile`. Existing files can be found first with `client.beta.files.list({ ...params })`, a GET /v1/files that returns a `BetaFileMetadataPageCursor`.

**You hold a skill ID.** `client.beta.skills.delete(skillID, { ...params })` sends DELETE /v1/skills/{skill_id} and returns a `BetaDeletedSkill`. The other methods on `client.beta.skills` are `create`, `retrieve` and `list`, with no update method among them.

| Object | Removal-related methods |
|---|---|
| Memory store | `delete`, `archive` |
| Memory | `delete` |
| Memory version | `redact` |
| File | `delete` |
| Skill | `delete` |